**Q: I saw something called SearchFit SEO in the Claude plugin marketplace. Is it a paid tool, and where does it run?**

SearchFit SEO is free. It is an AI-powered toolkit for SEO (search engine optimization, the work of making pages rank better in search results), packaged as a plugin and listed in the Claude plugin marketplace. Its listing describes it as "A comprehensive, free AI-powered SEO toolkit that brings professional-grade search optimization directly into Claude Code." The listing's short tagline reads "Free AI SEO toolkit: audit, strategy, optimize, markup, keywords, visibility. Works everywhere."